A twelve-month minimum lifespan can be read from two dates: release on September 1, 2026, and a commitment from Anthropic not to retire the model before September 1, 2027. The second date is a floor, so it marks the earliest possible retirement and not a scheduled one. These dates belong to Claude Mythos 5.1 (`claude-mythos-5-1`), whose status is listed as Active with verification required for access.